Testing a cost lever on the Claude API has a cost of its own, in approved model runs and in working time. A lever earns that testing only if its maximum saving is a meaningful part of the bill and large enough to pay the validation back. Most candidates miss that bar for a particular workload, and on a small bill all of them can, which counts as success and not failure. The report states this line explicitly as the point where the ranked shortlist stops.